`grant_required` can mean that Anthropic approved only specific workspaces, so the new one in your Claude Admin API Create Workspace request isn't covered. The request, which attaches a customer-owned Amazon S3 bucket for Enterprise Frontier Safeguards (EFS, beta), creates nothing. An organization with Legacy Zero Data Retention (ZDR) contacts its Anthropic account team. Any other organization works in three steps: create the workspace without a bucket, ask the account team to have it approved, and then attach the bucket.